**Slack plugin (knowledge-work-plugins)**

The Slack plugin is a partner-built entry in Anthropic's knowledge-work-plugins repository on GitHub, found under `partner-built/slack`. It holds the configuration needed to integrate Slack with two tools, Cursor IDE and Claude Code. With the plugin in place, agents interact directly with a Slack workspace. A user writes requests in natural language, and the agent can search messages, send communications, manage canvases and more.